**Claude Haiku 5.5: intended workloads**

Anthropic built Claude Haiku 5.5 for jobs that run at high volume and are sensitive to latency. Typical examples are classification, routing, extraction, and subagent tasks. Its comparative latency rating is Fastest, a ranking relative to the current Claude lineup. That rating does not promise a specific response time, since prompt length, output length, and thinking effort all change how long a given request takes.